A smart-home agent lets Claude call tools to check thermostats and lights. Before resending the assistant turn, the app drops blocks that look empty and keeps only a short list of block types. Follow-up requests have started failing with a 400 `invalid_request_error`.

The filter is the place to look. With tool use on the Claude API, every `thinking` and `redacted_thinking` block from the assistant turn has to be passed back exactly as received. This includes blocks whose `thinking` field is empty, so the rule that discards empty-looking blocks must skip them.

An application that filters content blocks by type before resending must include both `thinking` and `redacted_thinking` among the types it keeps. Keeping only the first is not enough. If the thinking blocks in the request don't match what the API returned, the request can get an error saying that these blocks in the latest assistant message cannot be modified.